**Reverse proxy numbers for `POST /v1/files`?**

*Putting a gateway in front of self-hosted Claude Managed Agents. Our defaults are tuned for small, fast JSON calls. What do uploads need?*

For `POST /v1/files`, the Files API's upload route, the proxy has to allow request bodies of 500 MB and requests that last 50 minutes. Uploads to a self-hosted server can be large and slow, so check the body-size limit and the request time limit separately: raising one leaves the other in force.

Two more settings apply to the same route. Turn off buffering, and set an idle timeout longer than 10 minutes. The Files API is in preview on self-hosted servers, and upload requests need the `self-hosted-files-2026-12-09` beta in the `anthropic-beta` header.